**Q: My script runs a Claude Agent SDK agent with `permission_mode="plan"` and no interactive session. The agent writes a plan and then tries to call `ExitPlanMode()`. Did I misconfigure something, and how do I get it to carry out the plan?**

This matches a known limitation. The Claude Cookbook's chief of staff agent notebook, published September 12, 2025 and configured with `claude-opus-5-5` in Python, reported that plan mode wasn't yet fully adapted for headless SDK applications. Plan mode makes the agent outline steps without acting, and the agent would try to call its `ExitPlanMode()` tool, which is only relevant in interactive mode.

When that happens, send a follow-up query with `continue_conversation=True`. The agent can then execute its plan in context.